In Anthropic's Marketing plugin, the campaign-plan skill treats the budget range, meaning an approximate budget or a budget tier, as an optional input to a campaign brief. When the user supplies no budget, the skill tells Claude to generate a channel-agnostic plan and to note where budget allocation would matter. The brief's Budget Allocation part and its per-channel budget suggestions depend on a budget having been provided.